**Formatting rules for `frameDomains` entries**

Each `frameDomains` entry names an `https` origin that an MCP App view in Claude loads in an `<iframe>`. Write the entry without a path and without a trailing slash: `https://editor.example.com` is correct, while `https://editor.example.com/` and `https://editor.example.com/app` are not. An internationalized host name goes in its `xn--` form. If an entry is written in a form that Claude doesn't accept, Claude treats that entry as undeclared and still applies the remaining entries in the list.